Priya, a second-year student in a housing clinic, has just sent a letter to a tenant she represents. She wants the case file to show that it went out, and she tends to forget that step once the letter is gone.

Her clinic uses the legal-clinic plugin from Anthropic's claude-for-legal GitHub repository, where `/client-comms-log` keeps a dated, append-only record of client contact for each case. The skill's integration guidance covers this moment: once a letter has been generated with `/client-letter` and sent, Claude is to offer to log it as an outgoing communication. The entry takes the direction `out` (clinic → client) and the medium `letter`.

This is an offer, not an automatic write. The skill calls for showing Priya the formatted entry and asking for confirmation first. The dated entry later answers any claim that "no one ever told me [X]."